Explaining how risk changed each day across asset classes is a job that a typical risk agent helps with, working alongside the risk managers on the firm's own data. Risk teams are building such agents so that context carries over from one day to the next. This description comes from the chapter on middle-office risk management in "The AI investment firm", a guide published by Anthropic.